**Will self-hosted Claude Managed Agents replay my recent configuration edits once the restored server boots, or is that on me?**

That's on you. Restoring a backup puts agents, environments, vault credentials, and sessions back exactly as they were when it was taken, and whatever changed afterward is undone. You repeat those changes yourself against the restored server. As an example, an agent that someone archived after the backup has to be archived a second time.

Do this while the old server runs without sandboxes, since that stage exists for correcting restored records. The environment keys that workers authenticate with also rewind: keys revoked later work again, and keys created later are gone.